**Decision guide: which Claude API limit question do you have?**

Claude API limits come from an organization's usage tier, the level that defines how much it may use. Find the situation below that matches yours.

**Your organization is new and its limits look lower than the published ones.** It may be in the Evaluation tier, where new organizations and those with limited usage history can start. Anthropic keeps these starting limits below the standard ones to help prevent fraud and abuse. They increase automatically as your usage history grows.

**You want to control how much individual workspaces use.** The service-configured limits are enforced for the organization as a whole. You can add user-configurable limits for your organization's workspaces.

**You expect to spend more than any fixed monthly cap allows.** The Start, Build and Scale tiers each carry a monthly spend cap. The Custom tier carries none, and its limits are worked out with the organization's account team.

**Usage is paused and you cannot wait.** Reaching a tier's spend cap halts API usage until the first day of the next month at 00:00 UTC. Request a higher limit to regain access earlier, because a move to a higher tier restores it.

**You use Claude Platform on AWS.** The same standard rate limits apply to you, while billing and limit management differ and Fast mode is unavailable. The Claude Console labels every organization there **Custom tier**, yet the Start, Build and Scale caps still hold.